**Briefing: building the peer comparison in an earnings preview**

*Subject:* Phase 3 (Competitor Analysis) of `earnings-preview-single`, a skill in the S&P Global plugin within the anthropics/financial-services repository.

*Choosing peers.* The candidate list comes from `get_competitors_from_identifiers`, called with `competitor_source="all"`. From it, Claude is instructed to keep the top 5-7 most relevant competitors that are public companies.

*Estimates.* The subject company and each peer get a call to `get_consensus_estimates_from_identifiers` with `period_type="quarterly"` and `num_periods_forward=4`. The result is a consensus mean earnings-per-share (EPS) estimate for each of the next four quarters, and adding the four gives NTM (Next Twelve Months) EPS.

*Storage.* Raw data is appended to a file in `/tmp/earnings-preview/` as soon as each tool call returns. All four files end with a `source` column.

| File | Other columns |
|---|---|
| `prices.csv` | `ticker`, `date`, `close` |
| `peer-eps.csv` | `ticker`, `period`, `diluted_eps` |
| `peer-market-caps.csv` | `ticker`, `market_cap`, `retrieval_date` |
| `consensus-eps.csv` | `ticker`, `period`, `consensus_mean_eps`, `num_estimates` |

*Comparable returns.* The Date Consistency Rule governs YTD, 1-year, 30-day and 90-day stock returns. Every ticker must be measured between identical start and end dates. To find the common base date, Claude looks in the completed `prices.csv` for the earliest trading day that all tickers share. A peer whose price data begins later therefore moves the base for the whole group, since the first overlapping date applies to all calculations. For each return calculation, the base date appears in the report's appendix.